**A refused reply when the app is missing from an unpaired Grid workspace**

A request to `@Claude` may be refused in an Enterprise Grid channel that your paired Slack workspace shares with a workspace lacking any Claude organization, even when the conditions for replying there are otherwise met. It happens, for instance, when nobody has added the app to that unpaired workspace. With guest access left at the default **Restrict**, the step responsible is Claude Tag's guest check, which runs ahead of the reply.